**Can one request field set thinking for both executor and advisor?**

It can't. In a Claude API request with an executor and an advisor, the thinking configuration lands on the executor alone, so editing its `type` is not a way to adjust the advisor. This rule for the `thinking` field holds whenever `tools` contains the advisor tool.